Screenshots are how a brewery's operations analyst currently shares the output of a Claude job that runs in the cloud each morning to plan keg deliveries. The brewery's developer wants those conversations in the internal wiki without manual copying.

The job is a Cowork scheduled task, and the brewery is a Claude Enterprise organization, so the Compliance API fits. Its remote session list returns cloud runs of Cowork scheduled tasks. Each session is one conversation, and its transcript holds the user prompts, assistant responses, and tool calls and results. The developer authenticates with a Compliance Access Key that has the `read:compliance_user_data` scope; an Admin API key (`sk-ant-admin01-...`) gets 403 Forbidden.

Access lasts only while the task exists. If the analyst deletes it, the sessions its runs started are deleted too, and the Compliance API cannot bring them back. The wiki import should run regularly and store its own copies.